If joins to a Zoom Video SDK session fail, token expiry and clock skew are two things to check. It should also be confirmed that the authentication token, called the signature/JWT, is being generated server-side. Both checks appear under step three, the auth step, in "Video SDK Triage Intake (What to Ask First)", a reference that belongs to the video-sdk skill of the Zoom plugin for Claude.